**Ruby script says nobody is marked, yet I marked them last week**

*I loop over our customers' user profiles, and `policy_attestations` comes back blank each time. Did the Enterprise Frontier Safeguards marks get wiped?*

A blank field from an ordinary request is not evidence of that. To see whether a user profile carries an Enterprise Frontier Safeguards (EFS) eligibility mark, retrieve it with the `platform-efs-attestation-2026-11-05` beta and read `policy_attestations` from that response. If you leave the beta off, the field might be empty, and the response can't confirm a mark.

Ruby uses `policy_attestations` as you wrote it. If a teammate ports the script, the Java and PHP SDKs call the field `policyAttestations`, and the C# and Go SDKs call it `PolicyAttestations`.